Dan is halfway through work on one case when a new client signs on. He wants to open a file for the newcomer without being pulled off the case in front of him.

The litigation-legal plugin in Anthropic's claude-for-legal repository handles this with `/litigation-legal:matter-workspace new <slug>`, the slug being a short lowercase name for the matter. Once the intake interview is done, the `matter-workspace` skill has Claude set up three files in `matters/<slug>/`: `matter.md`, written from the skill's template; `history.md`, seeded with a single "Opened" entry; and an empty `notes.md`.

The skill tells Claude not to auto-switch to the new matter, so Dan's current case stays active. Instead Claude is to ask:

```
Want to switch to `<slug>` now? (`/litigation-legal:matter-workspace switch <slug>`)
```

He can decline and run the switch command later.